The five workspace roles on Claude Platform are Workspace User, Workspace Limited Developer, Workspace Developer, Workspace Admin and Workspace Billing. A Workspace User can use only the playground. Both developer roles create and manage API keys and use the API, although the Limited Developer faces some limits in the Claude Console. A Workspace Admin manages settings and members, and Workspace Billing views the workspace's billing information. A member's role can differ from one workspace to another.